Elena's firm has linked its portfolio software to Claude but not the institution that holds client accounts. She would like to know whether each prep document will carry reminders about the missing link. Under the `/pre-meeting` skill in Anthropic's Claude for Financial Advisors plugin, the custodian (for example Schwab) is an optional source. If it isn't connected, the skill tells Claude to omit it entirely: no read, no "pending", no gap line, no offer to connect it and no mention in the close. Figures that both systems could supply, such as balances and holdings, come from the portfolio platform. The custodian is named in one place only. When the advisor asks what Claude would need, the answer lists the accounts, scheduled transfers and open account alerts it would add.